**Sequence of a drafting run in the brief-section-drafter skill**

This timeline follows the early stages that the brief-section-drafter skill, part of the litigation-legal plugin in Anthropic's claude-for-legal repository, prescribes for Claude.

**Loading context.** Claude reads `~/.claude/plugins/config/claude-for-legal/litigation-legal/CLAUDE.md`, which supplies the case theory and the house style: citation format, structure, tone and length norms.

**Conflicts gate.** Before drafting, Claude is told to look for the matter slug, the matter's identifier in the log, in `~/.claude/plugins/config/claude-for-legal/litigation-legal/matters/_log.yaml`. When the slug is missing, the instruction is to refuse and send the user to `/litigation-legal:matter-intake`. The skill describes this gate as unbypassable.

**Step 1, choosing the brief section.** Each type has its own job and inputs.

| Brief section | Job | Inputs |
|---|---|---|
| Statement of facts | Tells the story in the client's frame, cited to the record | Chronology, key documents, deposition cites |
| Standard of review | Sets the bar the court applies | Procedural posture |
| Argument | Makes the legal case | Issue, authorities, facts |
| Conclusion | Asks for relief | What the client wants |

**Step 2, the theory check.** Claude asks what this part of the brief must accomplish for the case theory. A statement of facts should make the theory the natural reading of the story, and an argument should connect law to facts in support of it. A contradiction with the theory means stopping and flagging the problem.

**Step 3, drafting.** Claude is directed to research the forum's local rules and the judge's standing orders for length, formatting, citation and filing requirements instead of relying on preferences. The drafting notes cite the local rule number or standing order section, and the rules are verified as current because local rules change.